A product manager opens her onboarding mockups after transferring them and can't find anywhere to sketch an arrow or drop in a shape. She also sees just one screen instead of the spread she remembers. Nothing has broken. A project moved from standalone Claude Design (claude.ai/design) to Claude opens one page at a time, with no canvas and no drawing or insert tools.

The bar at the bottom offers only Comment and Ask Claude, while Pages, Export, and Properties sit at the top. To get the full canvas and its tools, she converts the page: with edit access, she opens it and clicks "Convert to Artboards" (some pages show "Convert to Slides" or "Convert to Doc"). Claude creates a new artifact and leaves the original page unchanged, and the conversion counts toward her usage limits.